**Recording why an edit was tried**

Each round of eval-driven improvement on a Claude-powered app leaves a written account of the change attempted. When the next move is obvious, because the user asked for a particular fix or the last result clearly indicates one, that account is written directly and analysis is skipped. Otherwise an analyzer subagent studies train transcripts, and its short rationale, naming the traces that motivate the edit, is what gets saved. Either version goes in `vN/change.md`.